Six tasks were assigned at the homeowners' association meeting, but the minutes app lists exactly one. Each task record holds an owner, a title and, at the end, a long `comments` field.

That final field is the thing to inspect. The app uses JSON outputs, the part of structured outputs on the Claude API that shapes the reply to a schema, with `claude-sonnet-5-6`. An array can stop after its first item when the last property of each item is long free text.

The schema change has three parts. Make `comments` required. Allow `null` for it if some tasks come with no remarks. Then list a short required property after it, so the free text no longer closes the item. Moving `owner` below `comments` does that without adding a field.